With no server copy to lean on, every request must carry the whole conversation itself: the `system` prompt, all saved history and the newest messages. Two items that threaded requests needed are now gone, the `thread` object and the `message-threads-2026-08-12` entry in `betas`. Such ordinary Messages API requests are used on each turn after a conversation has fallen back from message threads (beta), for instance following a `thread_unsupported_request` error.